The top-level `cache_control` field, which enables automatic prompt caching in the Claude Messages API, draws a 400 error in three situations:

1. The request's last block has its own explicit `cache_control` whose TTL (cache lifetime) differs from the top-level one.
2. Four explicit block-level breakpoints are already present, leaving no slot for the automatic breakpoint.
3. The request goes to Amazon Bedrock (`bedrock-runtime`), which lacks automatic caching and needs explicit breakpoints on content blocks.

An explicit marker on the last block with the same TTL is not among these errors.